**Which beta flag goes with deleting an environment?**

I assumed there would be some environments-specific beta name for the delete call in the Claude API, and I've been guessing at strings. What should I actually send, and with which version date?

**Answer:** No guessing is needed. Anthropic's example requests for the Delete Environment endpoint (`DELETE /v1/environments/{environment_id}`) use the Managed Agents beta value, `managed-agents-2026-04-01`, paired with the API version `2026-10-21`:

```bash
-H 'anthropic-version: 2026-10-21' \
-H 'anthropic-beta: managed-agents-2026-04-01'
```

Notice that the two dates differ, so don't copy one into the other. The same pair appears in the examples for all three platforms: the Claude API at `api.anthropic.com`, Claude Platform on AWS, and Google Cloud (Anthropic managed). Both headers are formally listed as optional for this endpoint, but every example includes them.